A news publisher is deploying an archive-search assistant to Kubernetes, and the installer's token exchange keeps failing. The developer compares settings and notices that the identity rule spells its audience with `https://` at the front.

That prefix matters for MCP tunnels on Claude Platform (research preview). The setup component authenticates to the Tunnels API by exchanging an OIDC JWT through a federation rule, and the audience is one of the things that can make the exchange fail. The Helm chart defaults to the audience `api.anthropic.com`, which has no scheme.

If the federation rule's audience is `https://api.anthropic.com`, the two values differ. Set the chart value `api.wif.audience` to `https://api.anthropic.com` so it matches the rule. Before installing again, delete the leftover setup Job, `mcp-tunnel-setup`, because Helm doesn't manage hook resources.